Claude for Teachers gives verified US K-12 educators Pro-level Claude features, and both Claude Code and Claude Cowork are part of the package. On top of that, it adds teaching skills for lesson planning and differentiation that are grounded in learning science. Education connectors from partners, among them MagicSchool, TeachFX, and Canva for Education, are included as well, along with FERPA-aligned protections.